At most 20 tag keys come back at once by default when a Claude Enterprise organization retrieves its project tag categories, and more can be requested. Only active keys appear, with the most recently created at the top. They arrive in a `data` array next to a `next_page` field. Every entry has a `type` of `"project_tag_key"` along with `id`, `key`, `allow_any_value`, `created_at` and `archived_at`. The Admin API request that returns them is List Project Tag Keys, in beta.